**Q: Read-only or write access for Claude Tag connectors?**

It depends on the category of tool that the connector, Claude's own credential for a service, reaches. The recommended levels for Claude Tag are:

| Category | Recommended access |
| :- | :- |
| Knowledge and docs | Read |
| Data warehouse | Read |
| Monitoring | Read |
| Go-to-market | Read |
| Code | Read and write |
| Issue tracking | Read and write |

Grant read-only wherever the table says read. Claude can never exceed what the key allows, so a read-only Snowflake or Datadog credential keeps Claude to reading in that tool, whatever someone asks for in a Slack channel.